**Q: A teammate mentioned `claude-opus-5-6` and I assumed it was a typo. Is that a real model, and which version of the Anthropic C# SDK knows about it?**

It is a real model name. Version 13.24.0 of the Anthropic C# SDK, released on 2026-12-21, added both `claude-opus-5-6` and `claude-sonnet-5-6`. That release also brought the `schema_enforcement_failed` stop reason and thinking titles, which were marked as beta.

If your code inspects stop details on beta messages, note the follow-up release. Version 13.25.0 (2026-12-22) added `schema_enforcement_failed` to the beta `stop_details` types, so the stop reason arrived in 13.24.0 and its entry in the beta stop details came one version later. In 13.25.0 the beta `stop_details` also became a union, so check its type before reading fields.